**We're pinned to `claude-sonnet-4-6` for now. Does the text editor tool need a Claude 5 model?**

No, `claude-sonnet-4-6` supports it. The text editor tool, which lets Claude view, create and edit files through the Messages API, works with these twenty models:

- **Fable:** `claude-fable-5-2`, `claude-fable-5-1`, `claude-fable-5`
- **Mythos:** `claude-mythos-5-2`, `claude-mythos-5-1`, `claude-mythos-5`, `claude-mythos-preview`
- **Opus:** `claude-opus-5-6`, `claude-opus-5-5`, `claude-opus-5`, `claude-opus-4-8`, `claude-opus-4-7`, `claude-opus-4-6`, `claude-opus-4-5-20251101`
- **Sonnet:** `claude-sonnet-5-6`, `claude-sonnet-5-5`, `claude-sonnet-5`, `claude-sonnet-4-6`
- **Haiku:** `claude-haiku-5-5`, `claude-haiku-4-5-20251001`

Your pinned model is the only 4-series Sonnet on the list. If you upgrade within the Sonnet family later, `claude-sonnet-5`, `claude-sonnet-5-5` and `claude-sonnet-5-6` all support the tool as well. Two of the identifiers, `claude-opus-4-5-20251101` and `claude-haiku-4-5-20251001`, include a date suffix.